**`clear_at: "next_user_message"`**

`clear_at: "next_user_message"` marks a `role: "system"` message as turn-scoped on the Claude API, and it requires a beta. It is the append-only form of a per-turn reminder under preserved thinking, where replayed `thinking` blocks need the earlier conversation unchanged. Append the message after the tool results and leave every earlier copy in the history. Without the beta, place a text block after the `tool_result` blocks and never remove it. On Claude Sonnet 5.5, neither form should follow every tool result.